**Q: Our plan is to wrap each thing our API offers as its own agent tool. Does that match the tool guidance in the single-agent-loop-kit?**

It doesn't. The "Shipping a tool" checklist in the kit's `skill/templates/CONTRIBUTING-skills.md` template says of a tool: "It does one thing a user wants, not one thing an API offers." The unit of design is the user's goal, so mirroring the API's offerings one for one misses the requirement. The checklist also says the tool returns raw data. Its description has to say when to use the tool and must not overlap with another tool's description. In the same template from anthropics/single-agent-loop-kit, each tool is owned by the team that owns the API behind it.